# RBAC Groups in the Claude API and the Limits on SCIM Groups

The beta organization endpoints of the Claude API let an organization manage the RBAC Groups in its Claude Enterprise tenant. An RBAC Group is a named group whose members are Users, and every group endpoint sits under `/v1/organizations/rbac_groups`.

Two calls read groups. `GET /v1/organizations/rbac_groups` returns the groups in the tenant, and `GET /v1/organizations/rbac_groups/{rbac_group_id}` returns a single group by its ID.

What can be changed depends on a group's source type. A group created through the API has source type `"direct"`, while a group provisioned by an identity provider has source type `"scim"`. The API restricts `"scim"` groups in three ways.

**Renaming.** Update RBAC Group, `POST /v1/organizations/rbac_groups/{rbac_group_id}`, changes a group's name. A `"scim"` group cannot be modified through the API.

**Membership.** `GET /v1/organizations/rbac_groups/{rbac_group_id}/members` lists a group's members. A `POST` to that same path adds a User, and `DELETE /v1/organizations/rbac_groups/{rbac_group_id}/members/{user_id}` removes one. For a group provisioned by an identity provider, the API can neither add nor remove members.

**Deletion.** Delete RBAC Group, `DELETE /v1/organizations/rbac_groups/{rbac_group_id}`, removes a group. This restriction is worded differently from the other two, because it carries a condition: a `"scim"` group cannot be deleted through the API while a directory is connected. The rules on renaming and on membership are stated without that condition.